A retired nurse preparing for a family budget talk asks Claude to review her linked accounts with Personal Finance in Claude. The review goes well, but when she follows up in that chat with a request for a PowerPoint deck, Claude doesn't produce one. Last week it made her a deck without trouble, so she thinks a setting has broken.

The likely cause is the chat itself. After Claude uses linked accounts in Personal Finance in a conversation, it may not be able to run code, create Word, Excel, PowerPoint or PDF files, or publish an artifact (content such as an HTML app or a diagram) there. Those are the outputs code execution and file creation normally provides. Other options stay open in that chat: she can ask for text and tables shown in the conversation, or for a plain text file such as .csv, .md or .html.